A tech lead commits a set of Claude Code rules for his repo. A new hire clones it and reports something odd: Claude Code blocks reads of `.env`, yet the typecheck command the lead pre-approved isn't treated as approved on her machine.

This is how the shared file `.claude/settings.json` works in Claude Code. The file and its hooks (commands that run at fixed points in Claude's loop) belong to the repo and apply to everyone who works in it once committed.

```json
{
  "permissions": {
    "allow": ["Bash(pnpm tsc --noEmit)"],
    "deny": ["Read(./.env)"]
  }
}
```

The parts take effect at different times. Deny rules apply right away. `allow` rules wait until each person accepts the trust dialog for that folder, so the new hire needs to accept it. Workspace trust also decides when the file's hooks start running on her machine.